**Two limits are biting us in Claude Code: model discovery on our LLM gateway times out, and big workflows run too few agents at once. Can either be raised?**

Both can, through environment variables added in Claude Code 2.1.269.

`CLAUDE_CODE_GATEWAY_MODEL_DISCOVERY_TIMEOUT_MS` extends the timeout for model discovery against the LLM gateway's `/v1/models` endpoint. The default is 3 seconds.

`CLAUDE_CODE_WORKFLOW_MAX_CONCURRENT_AGENTS` raises the Workflow tool's per-run concurrent agent limit, the number of agents that one run can have going at the same time. It takes values in the range 1–256 and is meant for inference-bound fan-outs, where work is spread across many agents and model inference is the limiting factor.